If a request that requires a tool call errors on a Claude model that otherwise allows such requests, the thinking configuration is one thing to inspect. In the Claude API, a required call comes from `tool_choice` type `any` or `tool`, known as forced tool use. The compatible mode is adaptive thinking. The incompatible one is manual extended thinking, written `thinking: {type: "enabled"}`, which produces an error alongside either type. Switching modes doesn't help on Claude Fable 5.2 and 5.1, Mythos 5.2 and 5.1, Opus 5.6 and 5.5, or Sonnet 5.6 and 5.5, where forcing always returns a 400 error.